A PHP application that receives a refused response from the Claude API often needs more than the bare fact that Claude declined. The kind of refusal and a description of it come back with the message itself. When `stopReason` equals `'refusal'`, the Anthropic PHP SDK exposes them as `category` and `explanation`, both properties of the structured object named `stopDetails`.